An MCP server URL definition, a context-editing config and a compaction config have one thing in common in the Anthropic C# SDK for the Claude API: each is a beta-endpoint type used with `client.Beta.Messages.*`. A developer adding any of them looks past the non-beta `Anthropic.Models.Messages` namespace. These configs, `BetaRequestMcpServerUrlDefinition` and `BetaMessage` are all located in `Anthropic.Models.Beta.Messages`.

```csharp
using Anthropic;                      // AnthropicClient
using Anthropic.Models.Beta.Messages; // types for client.Beta.Messages.*
```